Defining an agent, configuring the place where it runs and launching a session are three activities that share one data handling status. None is eligible for HIPAA, and none is eligible for Zero Data Retention (ZDR) unless it takes place in self-hosted Managed Agents under Legacy ZDR. The status belongs to Claude Managed Agents (beta), and the endpoints it applies to are `/v1/agents`, `/v1/environments` and `/v1/sessions`.